**I wrote a Skill folder. How does it get onto Claude Platform, and how do I maintain it later?**

Upload it through the Skills API, which is also where you manage it afterward. Once uploaded, the folder of instructions, scripts, and resources is a custom Agent Skill in your workspace with a generated `skill_id`.

The API reference is split in two. The Skill management reference covers CRUD operations (create, read, update, delete) for Skills themselves. The Skill versions reference covers version management separately. Both give the request and response schemas and all parameters.

Using the Skill is a different step from managing it: that happens in the Messages API, where you list it under `container.skills` with `type` set to `custom` and include the code execution tool in `tools`.